**Worked Example: A Claim Review Through Two Checkpoints**

Suppose an enterprise proposes an agent for claim review as one entry in a long list. Anthropic's forward deployed engineering (FDE) team says most enterprises it works with have tens to hundreds of such proposals, and that its first job is narrowing them to the ones that are high value and ready to build. Its December 2026 playbook uses two checkpoints to sort each one into Build, Delay, Redirect or Backlog.

**Checkpoint 1: is it agent-shaped?** This question is asked through both a technical and a commercial lens. The FDE team judges a process step by step, because most real processes mix solution types. A claim review usually has deterministic steps, a few judgment calls, and a lot of fetching and formatting in between. For steps where deterministic rules are enough, the recommendation is to write code. If writing the rules down revealed the whole review to be deterministic, building an agent would repeat what the team calls a common failure. Assume that real judgment calls remain and the use case passes.

**Checkpoint 2: is it ready to build?** Systems and environments, process knowledge, data access, people, and security and compliance must each be in place or have a firm date before a dedicated team is assigned. Assume that the systems item is met: source systems and APIs are named, credentials and network paths are confirmed, and a test environment mirrors production, so neither the MCP servers nor the prod environment gets blocked later. Process knowledge requires current standard operating procedures, documented decision logic, and the edge cases experienced people handle by instinct. Assume that the procedures are out of date, with no firm date for updating them.

**Result.** The use case is agent-shaped but not ready, so it goes to Delay rather than advancing to Discover and design.